An architecture studio keeps master templates in a shared folder. Its administrator wants Claude to consult them in a third-party (3P) Claude Desktop deployment without altering the originals, and staff have been copying files elsewhere first.

Claude Desktop v1.26832.0 (2026-08-06) added an access mode to each `allowedWorkspaceFolders` entry. With `mode` set to `ro`, Claude can read and search the folder but not change it. In Cowork, writes are blocked, and Claude is directed to put modified copies in the session outputs folder. An entry with no `mode` stays read-write, so existing configurations were unaffected.

The release came with a limit: in the Code tab, `ro` covered only Claude's file tools. Bash in the Code tab and SSH sessions did not yet enforce it, so the templates were not protected from those routes.